**My company might own the code I write at work. If I contribute to anthropics/anthropic-sdk-rust on its behalf, my own CLA signature covers that, right?**

Not according to the project's contributing guide. Every contributor to the Anthropic SDK for Rust signs the Contributor License Agreement (CLA) once, but the guide adds a step for your situation. When you contribute on behalf of your employer, and that employer may have rights in the contribution, the employer should sign Anthropic's Corporate CLA. To arrange the Corporate CLA, write to opensource-cla@anthropic.com. Note that the condition is that the employer "may have rights" in the work, so the step applies even when ownership is only possible.